When Anthropic has verified the identity of a plugin's developer, the Claude marketplace shows the plugin with the developer tier Verified. One plugin that carries this tier is a DevExpress package of skills for working with DevExtreme. Someone browsing by category would find it under Engineering and under Code, where it is listed by the name Dx Devextreme.